`anthropic.BetaFallbacksParamUnion` is the Claude Go SDK type of the `Fallbacks` field, and its `OfBetaFallbackArray` variant lists the models that re-serve a request Claude Fable 5.2 has declined. The field travels with a beta and goes through the beta messages endpoint:

```go
resp, err := client.Beta.Messages.New(ctx, anthropic.BetaMessageNewParams{
    Model:     "claude-fable-5-2",
    MaxTokens: 16000,
    Betas:     []anthropic.AnthropicBeta{anthropic.AnthropicBetaServerSideFallback2026_07_01},
    Fallbacks: anthropic.BetaFallbacksParamUnion{OfBetaFallbackArray: []anthropic.BetaFallbackParam{{Model: anthropic.ModelClaudeOpus4_8}}},
    Messages:  []anthropic.BetaMessageParam{ /* ... */ },
})
```

Server-side refusal fallback of this kind is documented only for the Claude API and Claude Models on Google Cloud (Anthropic managed).